A follow-up question like "Can you shorten that?" makes sense only beside the exchange that came before it. A Go chat program using the Anthropic Go SDK therefore resends the entire `messages` slice on each turn. The new user turn is built with `anthropic.NewUserMessage` and `anthropic.NewTextBlock`. Ahead of it goes the assistant's previous reply, added through `message.ToParam()`.

```go
messages = append(messages, message.ToParam())
messages = append(messages, anthropic.NewUserMessage(anthropic.NewTextBlock("Can you shorten that?")))

next, err := client.Messages.New(context.TODO(), anthropic.MessageNewParams{
	Model:     anthropic.ModelClaudeOpus5_6,
	MaxTokens: 1024,
	Messages:  messages,
})
```